**AI Fluency for Scientists (beta): overview**

AI Fluency for Scientists (beta) is a course on Claude Academy. It is a structured program that teaches scientists how to approach their work in an AI-fluent way. The course contains 40 lessons and takes about 3 hours in total. It is labeled beta, and finishing it earns no completion badge.